**Suppose a skill has three shell commands that run on load and my hook returns `continue: false` for the third. Have the first two already run by then?**

They haven't. In Claude Code v2.1.332 or later, the `PreSkillShellCommand` hook is consulted about these load-time commands, called injected commands, and Claude Code collects your hooks' answers before it runs the first one. When a hook returns `continue: false`, none of the skill's injected commands runs, and invoking the skill fails with `Operation stopped by hook: <stopReason>`.

This differs from an ordinary block. Exiting 2, `permissionDecision: "deny"`, or top-level `decision: "block"` stops just that command, and the skill still loads.